**Where do stored credentials go when I create a Managed Agents session?**

Reference them through `vault_ids`. A vault holds stored credentials, and the optional `vault_ids` parameter of `POST /v1/sessions` in the beta Claude API is an array of strings listing the vaults whose credentials the agent can use during the session. The array contains vault IDs, and it sits at the top level of the request body next to the required `agent` and `environment_id` parameters. You can list more than one vault.

```json
{
  "agent": "YOUR_AGENT_ID",
  "environment_id": "YOUR_ENVIRONMENT_ID",
  "vault_ids": ["YOUR_VAULT_ID"]
}
```